**Q: Which files does the `/chronology` skill in the litigation-legal plugin read before it starts, and where do I find the finished timeline?**

The skill, part of Anthropic's claude-for-legal repository, tells Claude to load two files first. The matter's `matter.md` supplies the theory, the pivot fact and the key facts. The plugin's `CLAUDE.md` supplies the document storage sources and the default matter folder pattern. The result goes to `chronology.md` in the same folder as `matter.md`, or to a format variant when a flag asks for one. The paths are below, where `[slug]` identifies the matter:

```
~/.claude/plugins/config/claude-for-legal/litigation-legal/matters/[slug]/matter.md
~/.claude/plugins/config/claude-for-legal/litigation-legal/CLAUDE.md
~/.claude/plugins/config/claude-for-legal/litigation-legal/matters/[slug]/chronology.md
```